**How to follow session shares with the Compliance API**

The activity feed at `GET /v1/compliance/activities` records what happens to a session share under three activity types. These steps rebuild each share's history.

1. Request the three types with the `activity_types[]` query parameter, which cannot be combined with `exclude_activity_types[]`.

```
GET /v1/compliance/activities?activity_types[]=session_share_created&activity_types[]=session_share_accessed&activity_types[]=session_share_revoked
```

2. Keep paging until `has_more` is `false`. A page can contain fewer than `limit` activities while more remain.

3. Group the records by `share_id`. All three types define this string, but it is optional and may be null, so set aside the records that lack it.

4. Take `access_level` from the `session_share_created` record to see what level of access the share granted, and take `reason` from `session_share_revoked` to see why the share was revoked. Both are optional, nullable strings.

The Python below works on activities already parsed from the response's `data` array:

```python
shares, unmatched = {}, []
for activity in activities:
    share_id = activity.get("share_id")
    if share_id is None:
        unmatched.append(activity)
        continue
    entry = shares.setdefault(share_id, {"accesses": 0})
    kind = activity.get("type")
    if kind == "session_share_created":
        entry["access_level"] = activity.get("access_level")
    elif kind == "session_share_accessed":
        entry["accesses"] += 1
    elif kind == "session_share_revoked":
        entry["reason"] = activity.get("reason")
```

Leave `session_revoked` out of this query. Despite the similar name, that activity (the `SessionRevoked` object) says that a user revoked a specific session. It has no `share_id` or `reason`, and carries only `type`, `actor`, `id`, `created_at`, `organization_id` and `organization_uuid`.